**Q: I'm trying to see who owes me and what I owe, and my books are in Zoho. How does the Small Business plugin put that together?**

The plugin's report-builder skill, from Anthropic, builds both sides from lists, since Zoho Books has no aging report endpoint. For accounts receivable (AR) aging, it calls `list_invoices` with `status=overdue` and buckets the results on `due_date`. It adds `list_contacts` with `filter_by=Invoice.OverDue` to get each customer's `outstanding_receivable_amount`.

Accounts payable (AP) is narrower. The skill notes that Zoho Books exposes no bill object and no vendor payments, so AP means open commitments only: open purchase orders from `list_purchase_orders`, plus `list_expenses` with `status=unbilled`.